Zoom AI Services Scribe follows a five-step core workflow, as laid out in the `scribe` skill of the Zoom plugin for Claude:

1. Get Build-platform credentials and generate an HS256 JWT.
2. Choose fast mode for one short file, or batch mode for stored archives or large sets.
3. Submit the transcription request.
4. For batch jobs, poll job/file status or receive webhook notifications.
5. Persist and post-process the transcript JSON.